**Troubleshooting: paging problems with List Workspace Members**

These entries concern List Workspace Members, a beta organization endpoint of the Claude API called with `GET /v1/organizations/workspaces/{workspace_id}/members`.

**Symptom: only 20 members come back, although the Workspace has more.**
The request probably omitted `limit`, the optional query parameter for the number of items per page, whose default is `20`. It can be raised as far as `1000`. Check the boolean `has_more` as well, since a value of `true` means that more results remain in the direction that was requested.

**Symptom: there seems to be no way to return to the previous page.**
Backward paging uses the optional `before_id` query parameter. It is a string containing the ID of an object that acts as a cursor, meaning a position marker in the list. When it is provided, the endpoint returns the page of results immediately before that object. The value to pass is `first_id` from the current response, which is the first ID in the `data` list.

```bash
curl "https://api.anthropic.com/v1/organizations/workspaces/$WORKSPACE_ID/members?before_id=$FIRST_ID" \
    -H 'anthropic-version: 2026-10-21' \
    -H "Authorization: Bearer $ANTHROPIC_API_KEY"
```

**Symptom: `has_more` is `false` after paging backward, yet later members exist.**
The field describes only the requested page direction. On a `before_id` request, `false` says that nothing more lies before the returned page, and it makes no statement about members after it.

**Symptom: the client fails while parsing `first_id`.**
The type of `first_id` is string or null. A parser that demands a string has to be changed to accept null too.